Jonas has a weekly smoke-test review that Claude runs in the cloud. His platform team now wants the deploy pipeline to start that same review after each release.

The review is a Claude Code cloud scheduled task (research preview on Pro, Max, Ultra, Team and Enterprise plans), and it needs an API trigger, an HTTP endpoint that starts the task. Jonas adds it on the web:

1. At claude.ai/code/routines, click the task, open the menu next to its name and select **Edit**.
2. In the **Trigger** row, click **+** and select **API**.
3. Copy the **Fire URL** and click **Generate token**.
4. Copy the token from the **Token generated** dialog immediately.

The token appears once and can't be retrieved later, so he stores it somewhere secure. The trigger takes effect as soon as the token is generated, and **Save changes** isn't needed.